**Why is Claude Haiku 5.5's price listed as "from" $0.10?**

*Does it go up with usage, or what? Some of my prompts are 150,000 tokens.*

The rate depends on the length of the prompt. Claude Haiku 5.5 has two tiers, priced per million tokens (MTok):

| Prompt length | Input | Output |
| :--- | :--- | :--- |
| Up to 100,000 tokens | $0.10 / MTok | $0.50 / MTok |
| Over 100,000 tokens | $0.50 / MTok | $2.50 / MTok |

"From $0.10" is the input price in the lower tier. Your 150,000-token prompts fall in the upper tier, where both rates are five times higher. The prompt's length sets the output rate too, so responses to those long prompts cost $2.50 / MTok.